**Stopping miscounts in a morning production report**

"Thirty of the 39 events" written beside a log that holds thirty-one is the kind of error a figures block is meant to prevent. The block lists each stated figure, its value and the filter that produced it, all printed from code run in the same session, and the report's text is written from it afterwards instead of from memory. It ships inside the report's structured data on attended and unattended runs alike, so readers can verify any number. The instruction to Claude is Step 10, Emit, in the Claude for Manufacturing skill `daily-production-report`.